**Merging, splitting or rotating a PDF from the shell**

Three shell commands cover merging, splitting and rotating PDF files. `pdftk file1.pdf file2.pdf cat output merged.pdf` combines two documents into `merged.pdf`. Running `pdftk input.pdf burst` breaks `input.pdf` apart. A page is turned with `pdftk input.pdf rotate 1east output rotated.pdf`, which saves to `rotated.pdf`. All three use pdftk, which the `pdf` skill in the research-agent demo (GitHub repository anthropics/claude-agent-sdk-demos) includes among its command-line tools on one condition: that pdftk is available.